Privacy measures in the Message Batches API include independent processing and time-limited results. Each request within a Message Batch is handled separately, and no data leaks from one request to another. Results remain available for a limited period of 29 days after the batch is created, and they follow Anthropic's data retention policy. An application that needs the results for longer has to retrieve them within that period.